**Claude did our migration to Claude Opus 5.6 for us. Is that good enough to point live users at it?**

Not yet. Suppose you ran this:

```text
/claude-api migrate this project to claude-opus-5-6
```

The migrated application still needs testing in a development environment before production traffic switches to Claude Opus 5.6. That's the final item on the migration checklist, and it applies to every starting model, however the edits were made. Requests that work on your current model can return a 400 error on Claude Opus 5.6 when only the model ID changes, so development runs are where you'd catch a setting that was missed. After the tests pass, move heavy Claude API traffic over gradually.